# Briefing: the HTTP interface of the cookbook research agent on Modal

**Context.** Anthropic's claude-cookbooks repository shows how to host the research agent from the notebook `00_The_one_liner_research_agent.ipynb`. Its `claude_agent_sdk/hosting/` directory offers three tiers, which are local Docker, Modal and Kubernetes, with Modal as the second. All three share one agent, one container image and one HTTP interface, so the two endpoints below exist in every tier.

**Messages endpoint.** `POST /sessions/{session_id}/messages` accepts a user prompt and streams the agent's turn back. On Modal, a client addresses it as `$MODAL_URL/sessions/{session_id}/messages` and includes these parts:

- the header `Authorization: Bearer $MODAL_TOKEN`
- the header `Content-Type: application/json`
- a JSON body such as `{"prompt":"What are the latest AI agent trends?"}`

The cookbook's sample request is issued with `curl -N -X POST`. A session ID must match `^[A-Za-z0-9][A-Za-z0-9_-]{0,63}$`, and an invalid one gets a 400 response.

**Health endpoint.** `GET /health` returns 200 with `{"status": "ok"}` and is meant as a liveness check for orchestration.

**What an operator must supply on Modal.** The endpoint exists, but the cookbook's Modal guide states that Modal does not probe it. For any deployment meant to last longer than a demo, the guide advises watching `/health` with one's own monitoring. When it no longer responds, the operator should recreate the sandbox, the Modal environment in which the agent's container runs.